**Developers' own cloud credentials signing Claude Code requests**

An admin may notice that developers' personal Google Cloud or Azure credentials are signing model requests even though Claude Code in the terminal is on the Enterprise Admin Console connection with in-app Workforce Identity or Entra ID sign-in. Allowing browser sign-in changes this: from then on, versions 2.1.345 and up sign developers in through the browser. The behavior comes from the `broker` sign-in flow, because the terminal has no way to use the OS identity broker.